An associate has finished the research file on an acquisition target, and the investment committee meets next week. The partner reviewing it needs to know where the gaps are before spending hours reading.

Anthropic's guide "The AI Investment Firm" covers this moment in its diligence-check use case. Before an idea or a deal reaches committee, Claude reads the associate's diligence file, the collected research supporting the investment, and compares it with two references: the firm's checklist and its past deals. Claude then produces a list of what is missing, what is thin and what is unsupported. In the guide's description, the partner's review starts from that list, so the partner opens with the flagged items in hand.